# Zoom Contact Center on the Web: What the Zoom Plugin's Reference Map Covers

Anthropic's knowledge-work-plugins repository on GitHub holds a Zoom plugin under `partner-built/zoom-plugin`. It is a Claude plugin for planning, building and debugging Zoom integrations. One of its skills is contact-center, and that skill contains a file called the Web Reference Map, stored at `skills/contact-center/web/references/web-reference-map.md`. The map is an index of names. It lists the APIs, events and methods of Zoom Contact Center on the web for four surfaces: the Contact Center App engagement APIs, the Campaign SDK, the video client and Smart Embed.

The first of these surfaces is described entirely by exact identifiers. For a Zoom Contact Center App, the map gives two engagement APIs, `getEngagementContext` and `getEngagementStatus`, and three engagement events, `onEngagementContextChange`, `onEngagementStatusChange` and `onEngagementVariableValueChange`. The names for context and for status each appear once as an API and once as an event, while the variable value appears only as an event.

Smart Embed is treated differently, because the map describes its event surface mostly by category. There are four categories. The init/config events are the only ones named exactly, as `zcc-init-config-request` and `zcc-init-config-response`. The remaining three are engagement and channel events, contact search request/response patterns, and resize and interaction events.

The word "engagement" therefore occurs on both surfaces. On the Contact Center App side it belongs to five named APIs and events, and on the Smart Embed side it labels a group of events that the map does not enumerate. Among the primary docs that the map links to is https://developers.zoom.us/docs/contact-center/smart-embed/.